**Managed settings keys that require Claude Code's organization sign-in**

`forceLoginOrgUUID`, `enforceAnthropicSignIn` and `requiredMinimumVersion` are the managed settings keys that require developers to sign in to an organization that manages Claude Code from the Enterprise Admin Console. Turn on sign-in from Claude Code first. Then deploy the keys as one small file, or add them to the managed settings you kept:

```json
{
  "forceLoginOrgUUID": "xxxxxxxx-xxxx-xxxx-xxxx-xxxxxxxxxxxx",
  "enforceAnthropicSignIn": true,
  "requiredMinimumVersion": "2.1.336"
}
```

Don't set `enforceAnthropicSignIn` or `requiredMinimumVersion` on a computer that also runs Claude Desktop on the organization's provider.